Describing things and choosing members are the two jobs that Jackson annotations do for a Java class behind a Claude structured outputs schema. To explain what a whole class represents, use `@JsonClassDescription`. For text about a single field or getter, the annotation is `@JsonPropertyDescription`. Hiding a `public` field or getter from the schema calls for `@JsonIgnore`, and exposing a non-`public` one calls for `@JsonProperty`. The Claude Java SDK reads all four, which come from the `com.fasterxml.jackson.annotation` package.

```java
static class Person {
    @JsonPropertyDescription("The first name and surname of the person")
    public String name;
}
```